**SDK availability of the client-side refusal fallback middleware**

The client-side refusal fallback middleware, a beta component that retries a refused Claude request on another model, ships in seven Claude SDKs:

- Python
- TypeScript
- C#
- Go
- Java
- PHP
- Ruby

Two Claude tools go without it. The Rust SDK has no such middleware, and neither does the `ant` CLI.